**The cached prefix on the Claude API**

The prefix is the repeated leading part of a request, such as the system prompt, tool definitions and earlier turns. Under prompt caching, the Claude API bills it at the cache-read rate in place of the input price, and that rate differs by model. Only what is new in a turn pays the cache-write rate of 1.25x. The cache lives 5 minutes by default, while an agent loop's turns come seconds apart, so most tokens on every turn receive the discount.